Citations exclude no Claude model. The feature, which returns the passages of a supplied document that back each claim in a response, is available on every model, and its Messages API entry gives the model coverage as "All models". Supported model IDs include `claude-opus-5-6`, `claude-sonnet-5-6`, `claude-haiku-5-5` and `claude-fable-5-2`. This coverage describes the Messages API only, since Managed Agents does not offer citations.